**Archiving a vault with a `gcloud` access token**

An access token printed by `gcloud auth application-default print-access-token` can authenticate a request that archives a vault, the Claude API object holding credentials for agents in sessions. The token is placed in the `Authorization` header as a bearer value. The POST is empty, with `Content-Length: 0`, and it also sends the version and beta headers.

```bash
curl -X POST https://claude.googleapis.com/v1/projects/$ANTHROPIC_GOOGLE_CLOUD_PROJECT/locations/global/workspaces/$ANTHROPIC_GOOGLE_CLOUD_WORKSPACE_ID/invoke/v1/vaults/$VAULT_ID/archive \
    -H "Authorization: Bearer $(gcloud auth application-default print-access-token)" \
    -H 'anthropic-beta: managed-agents-2026-04-01' \
    -H 'anthropic-version: 2026-10-21' \
    -H 'Content-Length: 0'
```

That request is how the beta Archive a Vault endpoint is called on Google Cloud (Anthropic managed).